**Errors tied to the move from standalone Claude Design to Claude**

The migration from standalone Claude Design to Claude is the topic behind a small group of Claude Code messages. One says that a server stopped working and ends with `has closed, so this server no longer works`. Two others concern a design system, either after the move (`This design system moved to Claude`) or while it is pending or under way (`This design system is moving to Claude`). For any of these, read the Claude support article titled "Migrate from standalone Claude Design to Claude".